### How long the Claude Code Bedrock wizard waits on AWS during verification

Sixty seconds is the default time that Claude Code's Bedrock setup wizard allows for an AWS call while verifying credentials. A credential lookup or identity check that runs past that limit causes the verification step to fail, and the wizard reports `Timed out after 60s waiting for AWS.`, followed by advice to check network and proxy settings and to raise the limit if a credential helper needs longer to prompt you. The environment variable `CLAUDE_CODE_AWS_CHAIN_RESOLVE_TIMEOUT_MS` changes the limit, and when you have set it, the number in the error reflects your value in place of 60.